An application still needs its own code to fetch the weather after `claude-opus-5-6` finds a deferred `get_weather` tool for a question about San Francisco. The model's call halts the response with `stop_reason: "tool_use"`, which signals the application to run the tool and send its output back in a `tool_result`. A deferred tool is one marked `defer_loading: true`, left out of context until found. The finding is done by Claude Platform's tool search tool, which discovers tools and does not execute them.